**I'm pretty new to desktop apps and want to put Zoom meetings inside an Electron app. What do I need to have ready before I start?**

Three things, according to the Meeting SDK Electron setup guide in the partner-built Zoom plugin for Claude, published in Anthropic's knowledge-work-plugins repository. First, you need an Electron and Node toolchain that is compatible with the SDK package you have chosen, so the package choice determines which toolchain will do. Second, you need a native build toolchain, which is used to compile Node addons (native code that Node loads). Third, you need a backend endpoint for SDK JWT signing, where a JWT is a JSON Web Token. That third prerequisite means the project includes a server-side piece as well as the Electron desktop app.